`https://identity.anthropic.com/claude-tag` is the retired issuer that Claude Tag identity tokens used to come from. Its discovery document and signing keys are no longer published, and tokens from the current issuer are not affected by the retirement. Anyone running the Claude Tag gateway sample (anthropics/claude-tag-wif-gateway-sample) who added the retired address to the `CLAUDE_TAG_ISSUERS` or `CLAUDE_TAG_ISSUER` environment variable should take it out and restart the gateway.